The assistant message that carries thinking blocks (Claude's reasoning) back to the Claude API is simply the previous response's `content`, added to `messages` as a single message with nothing altered. This is mandatory when the request returns tool results. In that case every thinking block belonging to the turn still in progress has to be included, not a selection of them.